**Q: Which kinds of legal tests does the employment-legal worker-classification skill expect to run into?**

The skill, part of Anthropic's employment-legal plugin, notes that jurisdictions commonly use one or more of five kinds of worker classification test: an ABC test, an economic-realities test, a common-law right-to-control test, a hybrid, or a purpose-specific statutory test. The phrase "one or more" matters, since a single jurisdiction may use several.

This list names common categories and is not a statement of the law. The skill has Claude research which test currently operates for the jurisdiction and purpose identified during intake before proceeding with the analysis.